**Look before you add: three settings that may already exist**

Connecting a Model Context Protocol (MCP) server to self-hosted Claude Managed Agents touches configuration that an earlier administrator may have created. In each case below, check the current state and extend whatever is there. The last two rows matter when your own certificate authority signed the MCP host's certificate, which you save as `ca.pem` and supply before allowing the host.

| Check | If it's present |
|---|---|
| An `mcp` section in the settings file | Add new hostnames to that section |
| `server.trustedCA.configMapName` in the server values file (Kubernetes) | Add the certificate to that ConfigMap's `ca.pem` |
| `SSL_CERT_FILE` in `.env` (Docker Compose) | Add the certificate to the file it names |

**Kubernetes, value not set.** Give `server.trustedCA.configMapName` the value `cma-trusted-ca` and create the ConfigMap:

```bash
kubectl -n cma-server create configmap cma-trusted-ca --from-file=ca.pem
```

**Docker Compose, variable not set.** The certificate has to be mounted in the server's container:

1. Copy `ca.pem` next to `docker-compose.yml`, then run `chmod go+r ca.pem`.
2. Uncomment the `/etc/cma-server/ca.pem` mount in `docker-compose.yml`. A `cma-server` service with its own `volumes:` list needs the mount there too.
3. Add `SSL_CERT_FILE=/etc/cma-server/ca.pem` to `.env`.
4. Run `docker compose up -d --force-recreate cma-server`.

Step 4 has two checks of its own. Find out which `COMPOSE_FILE` value or `-f` options started the stack, and use the same ones. Confirm as well that the terminal has no `ANTHROPIC_`, `CMA_`, `SSL_CERT_`, or proxy variables set.